**When the last assistant turn may open with text**

A text block at the head of the final assistant turn is allowed in one of the Claude API's thinking modes and not in the other. The mode that permits it, along with any other opening block, is adaptive thinking (`"adaptive"`). The mode that insists on a thinking block in first position is extended thinking (`"enabled"`, with a `budget_tokens` budget). On Claude Sonnet 4.6, which has both modes, migrating to adaptive thinking lifts the restriction.